An infrastructure administrator reviews a public Model Context Protocol (MCP) server before launch. She notices that whenever a caller sends the wrong answer, the server asks the same question again, and she worries that someone could loop this on purpose.

Multi Round-Trip Requests (MCP proposal SEP-2322, Final, created 2026-02-03) acknowledges the risk. A malicious client could deliberately put incorrect information in `inputResponses`, the object that carries answers to the server's questions. The server would then request the same information repeatedly, which generates load.

The proposal does not consider this a new concern, since malicious clients could already create load by sending malformed requests. Its advice to server implementors is to use standard techniques such as rate limiting and throttling. She applies those and leaves the re-asking behavior intact. SEP-2322 documents the accepted design, while the current MCP specification carries the authoritative requirements.